In a design-review assistant on Claude Fable 5.1, users connect and disconnect plugins during a chat. The developer's code rebuilds the tool list each time, deleting the entry of any plugin that was switched off. Sessions break right after such a change.

The cause is preserved thinking: each `thinking` block's signature records the set of `tools`, so altering that set mid-conversation stops earlier blocks from matching. When the Claude API enforces the check, the default result is a 400 error.

Adding or withdrawing a tool has an append-only form that keeps the reasoning valid. The developer uses `tool_addition` to bring a tool in and `tool_removal` to withdraw one, and leaves the tool's entry in `tools`. Withdrawing a disconnected plugin therefore means a `tool_removal` while its entry stays in the array. Merely reordering the `tools` array is harmless, since order is not an edit.